# Native file pickers in MCP hosts

So that hosts can offer native file pickers, one Model Context Protocol (MCP) working group is working on how file inputs are declared, both for tools and for elicitation. Den Delimarsky leads that effort, and the Discord channel for it is `#file-uploads-wg`. The group responsible is File Uploads, which is separate from the Filesystems working group.